A 404 that comes back when a Claude Enterprise organization asks for a Plugin's shares can mean that the organization itself owns the Plugin. Ownership decides what a Plugin has: one owned by a member has shares, and one owned by the organization has installation settings in their place. A script that loops over Plugins should therefore expect a 404 for each organization-owned one when it calls List Plugin Shares (`GET /v1/organizations/plugins/{plugin_id}/shares`) in the Claude Plugins API.